**Asking for a smaller window than Claude Code allows**

Jonas, a freelance web developer, wants his long Claude Code sessions to be compacted within a much smaller token budget. He puts a low number in an environment variable, and Claude Code warns him that it is using a larger figure.

The variable is `CLAUDE_CODE_AUTO_COMPACT_WINDOW`, and it has a 100k-token minimum. Claude Code handles two kinds of problem value, each with its own warning:

```
CLAUDE_CODE_AUTO_COMPACT_WINDOW="<value>" reads as <N> tokens, so Claude Code treats it as the 100k minimum
CLAUDE_CODE_AUTO_COMPACT_WINDOW="<value>" isn't a usable size, so Claude Code ignores it
```

A value that reads as fewer than 100k tokens is raised to the minimum, which is Jonas's case. A value that isn't a usable size is ignored. He can't go below 100k, so he sets a size at or above it.